**`/doctor`, `/config` and the Bash tool in 2.1.116**

Claude Code 2.1.116 brought three usability changes. `/doctor` can be opened while Claude is responding, without waiting for the current turn to finish. Search in `/config` matches option values, so searching "vim" finds the Editor mode setting. The Bash tool surfaces a hint when `gh` commands hit GitHub's API rate limit, so that agents can back off instead of retrying.